`user_profile_billing_not_authorized` can appear on the first customer-billed request after a Linked billing (beta) connection is created. A new connection, the link between a customer's Claude organization and your user profile, can take about 10 seconds to work after the code exchange. If the Claude API refuses a request with this code inside that window, wait for the 10 seconds to pass and send it again. A refusal that persists afterward calls for troubleshooting.